Halfway through his billing cycle, Devon, who is building a recipe-planning app on his own, decides to move from Claude's Max plan to the Ultra plan. His app calls the Claude API, and he wants to know whether he has to wait for next month before the larger developer allowance shows up.

He doesn't have to wait. That allowance is the monthly API credit for the Claude Platform, which is $100 on Max and $200 on Ultra. An upgrade from Max to Ultra grants prorated credits right away, and then $200 in each billing cycle after that. The credits go to the Claude Console organization linked to his plan, where the Billing page lists each credit with its amount and expiry date. Unused credits don't roll over; they expire at the end of each billing cycle.